The HTML report, the proof scripts, the shard builder and the dependency scripts of the code-modernization plugin (anthropics/claude-plugins-official) all fail to run if one prerequisite is missing: Python 3.8 or newer. Four of the plugin's commands rely on it, namely map, extract-rules, verify and report. The plugin's commands refer to the interpreter as `python3`, but a Windows machine may offer it as `py -3` or `python`, and whichever of these runs Python 3 takes its place. The `modernize-preflight` command lists it among the tools to check.